**I called `fork_session()` and got an ID back, but nothing happened. No reply from Claude, no activity at all. Did I do something wrong?**

No, that is the expected result. In the Python Claude Agent SDK (v0.1.51 or later), `fork_session()` writes a new transcript file to disk and returns its ID. It doesn't start the agent, so the fork is only a file until you resume it.

To make it a live conversation, set `resume=fork.session_id` on `ClaudeAgentOptions` and pass those options to `query()` along with your next prompt. The agent then loads the forked history and continues from where that history ends.